**What the `/core` entry point gained in 0.3.314**

Apps that import from `@anthropic-ai/claude-agent-sdk/core`, an entry point of the Claude Agent SDK for TypeScript, got one more function there in version 0.3.314. The addition carried an alpha label. From version 0.3.349, the function copies the options a session is sent, so later changes to those objects are not sent. That function is `prewarm()`.